**Reporting a failed request from a Python MCP tool**

If the National Weather Service sends back nothing usable, the `get_alerts` tool in the Python Model Context Protocol (MCP) weather tutorial stops with a message such as `Unable to fetch alerts for CA.` Nothing usable means either that no data came back or that the response has no `"features"` key. A state with zero active alerts does not count as a failure. With the Python MCP SDK (2.4.0 or higher), a tool signals this kind of failure by raising `ToolError` with the message text.

```python
if not data or "features" not in data:
    raise ToolError(f"Unable to fetch alerts for {state_code}.")
```